**Status event names for Managed Agents sessions and threads**

Running, idle, rescheduled and terminated each appear twice among the event types of Managed Agents sessions (beta, Claude API). One set is `session.status_running`, `session.status_idle`, `session.status_rescheduled` and `session.status_terminated`. The matching thread set is `session.thread_status_running`, `session.thread_status_idle`, `session.thread_status_rescheduled` and `session.thread_status_terminated`. Four other types sit beside those eight: `session.thread_created`, `session.error`, `session.updated` and `session.usage`. Those twelve are the event types that carry the `session.` prefix.